**What format does the reorder plan come in? I assumed the Small Business plugin's restock skill would hand me a markdown file unless I said otherwise.**

That assumption is mistaken. The restock skill in Anthropic's Small Business plugin tells Claude never to default to a markdown file. Claude is told to check the owner's stored `Output preference` in the `## Business context` block, following a shared style guide rule in `../../shared/artifact-style.md`, and to deliver the plan in that form.

The default is a visual artifact, which is an HTML page in the house style. An owner whose preference is "best for skill" also gets the visual artifact, because the skill regards this output as "a buy decision, not prose."